**Parsing the reply after archiving**

Kwame writes the backend for a logistics startup. His cleanup job archives old stores of agent credentials, and he wants to log something more useful than a status code. He needs to know what comes back.

The Claude API's beta Archive a Vault endpoint, `POST /v1/vaults/{vault_id}/archive`, answers a successful call with status 200 and a `BetaManagedAgentsVault` object, which describes a vault storing credentials for agents to use during sessions. The example response is:

```json
{
  "id": "vlt_011CZkZDLs7fYzm1hXNPeRjv",
  "archived_at": null,
  "created_at": "2026-03-15T10:00:00Z",
  "display_name": "Example vault",
  "metadata": {
    "environment": "production"
  },
  "type": "vault",
  "updated_at": "2026-03-15T10:00:00Z"
}
```

From this body Kwame can log `id` and `display_name`, record `created_at`, `updated_at` and `archived_at`, read `metadata`, and check that `type` equals `"vault"`. His parser should accept `null` for `archived_at`, since the example shows that value.